The `activity_types[]` query parameter on the Claude Platform Compliance API Activity Feed filters activities by type. Setting it to `cmek_preserve` returns Access Transparency preservation events, which record that Anthropic kept content beyond the standard retention window. This curl request reads the key from `ANTHROPIC_COMPLIANCE_ACCESS_KEY` and sets a limit of 50:

```bash
curl --fail-with-body -sS -G \
  "https://api.anthropic.com/v1/compliance/activities" \
  --data-urlencode "activity_types[]=cmek_preserve" \
  --data-urlencode "limit=50" \
  -H "x-api-key: $ANTHROPIC_COMPLIANCE_ACCESS_KEY" \
  -H "anthropic-version: 2026-10-21"
```